**Which message carries a background helper's findings back to the main agent?**

*First agent project, so bear with me. My Claude Fable 5.1 coding agent sent a helper off to review a module, then kept editing other files. The review is done now. Where do I put it?*

Put it in a `user` message. When a Claude Fable 5.1 lead agent keeps working while its subagents run, your harness passes each subagent's result to the lead in a later `user` message, once that result is ready. The tool call that started the review returned immediately, so it couldn't have held the findings. Do the same for every subagent. Also give the lead a separate tool for waiting on a result.